A company making its first hire in a state or country may find that its configured jurisdiction table has no entry for that place. In that case the review is meant to say so explicitly: this is the first hire there, the table does not cover it, and research is needed before the offer is sent. The instruction comes from the jurisdiction step of `hiring-review`, a skill that Anthropic publishes in the employment-legal plugin of its claude-for-legal repository.